Session webhooks are on the list of Claude Managed Agents features that work with async tools. Claude Managed Agents is in beta and uses the header `managed-agents-2026-04-01`. The support comes with one caveat: in a session with async tools, a call might get no webhook. An integration that counts on receiving a webhook for each individual call is therefore relying on something that the platform doesn't promise in these sessions.